**Protecting API clients from Claude Agent SDK version bumps**

Clients that parse an agent's streamed output can break after an SDK upgrade if what they receive is the SDK's own message types. When you expose a Claude Agent SDK agent as a real API, define a stable wire format of your own, a fixed shape for the data you send to callers. The Claude Cookbook's "Hosting your agent" notebook skips this step, which is fine for a teaching example: its Python HTTP server, `server.py`, passes raw SDK message types through the stream.